`always_ask` and `auto` are the two tool permission settings under which a subagent's tool call in a Claude Managed Agents (beta) multiagent session can pause for client approval. A call under `always_ask` pauses for approval, and a call under `auto` pauses when no determination was reached. Those paused calls are cross-posted to the primary thread, as are calls that require a custom tool result from the client. A call that the server denies under `auto` is different: it is not cross-posted, and its event appears only on the subagent's own thread stream.